# What the `active` status does and doesn't tell you

An External Storage is Anthropic's record of a bucket that you own, used with Enterprise Frontier Safeguards (EFS, in beta). For a Google Cloud Storage bucket, passing the activation checks moves that record to `available`. No workspace uses the bucket yet, because each one needs its own assignment. You make it on the workspace's Data retention page in the Claude Console, or with the Admin API's `POST /v1/organizations/workspaces/{workspace_id}`. The Python SDK sends that request like this:

```python
client = anthropic.Anthropic()

workspace = client.beta.organization.workspaces.update(
    "wrkspc_01AbCdEfGhJkLmNpQrStUvWx",
    inference_data_privacy={
        "safeguards_storage": {
            "type": "external",
            "external_storage_id": "estrg_01SDCCSbTxrXDpWc1phhtcfK",
        },
        "human_review": {"type": "disabled"},
    },
    betas=["efs-2026-10-01"],
)
```

Two fields are set here: `safeguards_storage` points the workspace's Sealed Safety Data at the bucket, and `human_review` switches Anthropic Human Review off. A third, `transcripts_storage`, is optional. Give it type `external` and the same `id`, in the same request, and Transcripts and Safety Cases go to the bucket as well.

When the call succeeds, the status changes to `active`.

**What has become true.** The record can no longer be deleted, and every other Anthropic organization is shut out from using this bucket for customer-owned storage. The first successful save or workspace creation in the Claude Console has the same effect. The time to verify that your key or token belongs to the right organization, or that you're signed in to it, is therefore before the request.

**What may not be true yet.** Data isn't necessarily reaching the bucket. An attach takes effect after a delay, so `active` is no evidence of delivery. Send test requests with no sensitive data and confirm that new objects arrive before the workspace carries traffic that must be stored there.